Priya runs backend infrastructure for a small online tutoring company. She wants a program on her Linux servers to sit in on Zoom classes with no one at a screen, and she wonders whether any Claude plugin has material on building that.

The Zoom plugin for Claude does. It is a partner-built plugin in the anthropics/knowledge-work-plugins GitHub repository, meant for planning, building and debugging Zoom integrations. Among its skills is a guide titled "Zoom Meeting SDK (Linux)", found at this path:

```
partner-built/zoom-plugin/skills/meeting-sdk/linux/linux.md
```

The guide covers embedding Zoom meeting capabilities into Linux applications, specifically for headless meeting bots (bots that join without a user interface) and for server-side integrations. That matches Priya's case, because her program would run on a server and join meetings unattended. The guide gives prerequisites, a quick start, a core workflow and C++ code examples.